An Enterprise admin who wants members using Claude Desktop extensions again chooses how far to reopen access in **Organization settings > Connectors**. Restoring just the approved ones takes a single choice, **Allow only the extensions on the list**, which refers to the allowlist. Restoring all of them means switching off **Limit the desktop extensions that your team can install on their desktop.** and confirming with **Allow any extension** when the **Allow any desktop extension?** dialog opens. Either path reverses **Block all desktop extensions**, a beta control that needs Claude Desktop 4.29.0 or later.